The figure to report from a cost-reduction search for a Claude-powered app comes from one final run, not from the scores that selected winners in each round. With prompt tuning complete and any cheaper re-probed pairing of model and effort promoted, effort is sampled again near the chosen setting at n>=3. Registered in advance, this run tests model, prompt and effort together. It is Step 5, the final effort re-sample, also called the joint confirm.